**Classifying failed model requests in Claude Code**

To count timeouts separately from overloads in Claude Code's beta traces, start with `claude_code.llm_request` spans whose `success` attribute is `false`. Such spans report the HTTP status in `status_code` and the message text in `error`. A more compact label is also recorded for failures on Claude Code v2.1.268 or later, with values like `server_overload` and `api_timeout`, and the attribute holding it is `error_class`.